**Debugging a stuck tool call in Claude Managed Agents. Where does the event record both the decision and the rule behind it?**

Two fields on the tool-use event cover that. `evaluated_permission` is the result of the permission check, and its value is `"allow"`, `"ask"` or `"deny"`. The `evaluation` object tells you which permission policy produced that result, through its `type`, such as `always_allow`, `always_ask` or `auto`. A call waiting on your approval under `always_ask` carries this pair:

```json
{
  "evaluated_permission": "ask",
  "evaluation": { "type": "always_ask" }
}
```

Most events include `evaluation`, but some do not, so check that it exists before reading its `type`. The `evaluated_permission` field itself is absent on some `agent.custom_tool_use` events.